**Organization-managed versus personal connector credentials**

Connector requests in a Claude Enterprise organization can run on a credential the organization manages and provisions through its identity provider (Enterprise Managed Auth) or on one a user connected through their own consent flow. The Claude API's `GET /v1/organizations/analytics/connectors` endpoint (scope `read:analytics`) counts distinct users for each kind, based on the token record behind each request, and one set of measurement, attribution and null rules governs both counts. Users on the organization's credential appear in `managed_auth_distinct_user_count`, and users on a personal one appear in `individual_auth_distinct_user_count`.